**My prompt tells Claude to speak up when it's unsure. Does that also handle a document that simply omits the data?**

Those are two separate triggers, and one instruction can name both: Claude being unsure about some aspect of the task, and the supplied material lacking necessary information. A prompt for analyzing a merger and acquisition (M&A) report ends this way:

```text
Focus on financial projections, integration risks, and regulatory hurdles. If you're unsure about any aspect or if the report lacks necessary information, say "I don't have enough information to confidently assess this."
```

Either condition leads to the same fixed sentence. Adapt the pattern by swapping "the report" for your own document type. Explicit permission to admit uncertainty can drastically reduce false information from Claude, though it doesn't eliminate hallucinations, so validate anything critical.